**Q: The buttons in my Claude Design prototype look close to ours. Does it really matter whether they're our actual components?**

It matters if you want the prototype to reflect what gets built. When Claude has your real components, the same buttons and forms your product already uses, the Claude Design prototype matches what engineers will build. Without them, Claude draws its own version, which only looks similar.

There are two ways to get a prototype that matches your product. The recommended one is to set up a design system, which keeps your colors, type and components in one place in Claude. The other is to ask for the design from a Claude Code session inside your project's repository, where Claude can read the code.